**Do I still use the environment key when going through a cloud platform?**

*I've run self-hosted Managed Agents workers on the Claude API with `ANTHROPIC_ENVIRONMENT_KEY`. We're now moving to Claude Platform on AWS. Same credential?*

No, the credential changes. When you use Claude Managed Agents (beta) through a cloud platform, the self-hosted worker authenticates with that platform's credentials in place of the environment service key, which is the key held in `ANTHROPIC_ENVIRONMENT_KEY`. This holds for Claude Platform on AWS and for Claude Models on Google Cloud (Anthropic managed), where Managed Agents is also in beta. The cloud credentials are then what you need to protect: on either platform, run tool calls somewhere they can't get at those credentials or at the cloud metadata server.